**I planned to point the Python `EnvironmentWorker` at Claude Models on Google Cloud (Anthropic managed). Any catch?**

That plan won't work. Self-hosted Managed Agents environments, where tools execute on your infrastructure, are supported on Claude Models on Google Cloud (Anthropic managed), but none of the pre-built workers support that platform. This rules out the Python, TypeScript and Go SDK helpers, and also the CLI's `ant beta:worker`. You write the worker yourself and have it call the Environments Work endpoints directly. Their reference is at `https://platform.claude.com/docs/en/api/beta/environments/work.md`. Your worker authenticates with Google Cloud credentials.